A solo developer's recipe-coaching chatbot resends the whole chat with each message, and long sessions are getting slow and costly. She wants the repeated part reused without restructuring her messages or deciding which piece to mark.

Automatic caching in Claude's Messages API suits this. It is a form of prompt caching that takes a single field: she puts `cache_control` at the top level of the request body, next to `model` and `messages`, and leaves the individual content blocks alone.

```json
{
  "model": "claude-opus-5-6",
  "max_tokens": 1024,
  "cache_control": { "type": "ephemeral" },
  "messages": [{ "role": "user", "content": "Can I swap butter for oil?" }]
}
```

The system sets the cache breakpoint, the point where the cached prefix ends, on the last cacheable block. Minimum token thresholds still apply. The field works on every platform except Amazon Bedrock (`bedrock-runtime`), which rejects it with a 400 error.